**Q: How big is the toolset in the Nevis connector for Claude, and is there anything for looking up users?**

The Nevis MCP connector lists 21 tools, and every name starts with the prefix "nevis_". The connector lets you work with Nevis, a wealth management platform, from Claude. Its tools fall into five groups: five for clients, five for notes, five for tasks, four for comments and two for users. The two user tools are nevis_get_current_user and nevis_list_users, named for retrieving the current user and for listing users. No tool for creating, updating or deleting a user appears in the list.